**Q: Prepping a witness next week. Can the claude-for-legal chronology skill give me a timeline for just that person?**

It can, on request. The chronology skill in the litigation-legal plugin of Anthropic's claude-for-legal repository offers a witness-specific variant, which the skill's argument hint lists as `--format=witness-[name]` among its format options. This variant filters the chronology to events where the named witness is the sender, recipient, attendee or subject. Its purpose is to feed witness prep and to help reconstruct what a witness knew and when they knew it.